# Salesforce Composite Endpoints Compared

Salesforce's composite endpoints pack several operations into one REST call. The API reference in the salesforce-api skill of Anthropic's claude-tag-plugins repository lists the following options.

| Endpoint | Capacity | Main trait |
|---|---|---|
| `POST /composite` | 25 subrequests | Later subrequests can use earlier results |
| `POST /composite/batch` | 25 subrequests | Independent, with no cross-references and no transaction |
| `POST`/`PATCH`/`DELETE /composite/sobjects` | 200 records | Same or mixed `attributes.type` |
| `POST /composite/tree/{type}` | 200 records total, 5 levels deep | A record and its nested children |
| `POST /composite/graph` | Multiple graphs | Each graph is its own transaction |

The two subrequest endpoints take different bodies:

```
POST /composite
{allOrNone?, collateSubrequests?, compositeRequest:[{method, url, referenceId, body?, httpHeaders?}]}

POST /composite/batch
{batchRequests:[{method, url, richInput?}], haltOnError?}
```

In `/composite`, a subrequest points to an earlier result with `@{RefId.fieldPath}`. The batch endpoint offers nothing equivalent.

The `/composite/sobjects` family, called Collections, works on records instead of subrequests. `POST` creates and `PATCH` updates, and every record in a `PATCH` must carry its `Id`. The `allOrNone` option sits in the body for `POST` and `PATCH` but moves to the query string for `DELETE`. Two related paths complete the family: `PATCH /composite/sobjects/{type}/{extField}` upserts as many as 200 records by external ID, and `GET /composite/sobjects/{type}` reads a batch using comma-separated `ids` and `fields`.

The tree endpoint builds its body from `records[]`, with `attributes.referenceId` and nested relationship arrays for the children.